**Looking up Claude in Slack usage by person or category**

To find one person's Claude Tag usage (Claude Tag is Claude in Slack), use their Slack user ID, for example `U0123ABCDEF`; a claude.ai user ID is the wrong identifier. That value goes in `claude_tag_user_ids[]`, which excludes non-Claude-Tag usage and usage not tied to a single user. To filter by spend category, pass `dm`, `engaged`, `monitoring`, `proactive` or `scheduled` to `claude_tag_categories[]`, which skips uncategorized usage. Both filters are on the Claude API's beta Get Token Usage By Dimension endpoint.

```
GET /v1/organizations/analytics/usage?starting_at=2026-03-01T00:00:00Z&claude_tag_user_ids[]=U0123ABCDEF
```